`inference_geo` takes first place when Claude Platform on AWS decides where a request's inference runs: if the request sets it, that value is used. Leaving it out hands the decision to the workspace's `default_inference_geo`, provided one is configured. With no default either, the request uses `global`. The platform also offers `allowed_inference_geos`, another workspace-level geography control. The request parameter works on Claude 4.6 and later models and returns a 400 error on earlier ones.